A facilities-minded IT administrator at a school district wants staff laptops to sleep on their normal schedule to save battery. She has been asking teachers one by one not to let Claude hold their machines awake.

A single managed-configuration key in Claude Desktop on 3P, the app's third-party mode, replaces those reminders. `keepAwakeEnabled` ("Allow keep awake") is a boolean available since version 2.7032.0, and it lets Claude keep the device awake.

```json
{ "keepAwakeEnabled": false }
```

With the value `false`, Claude never prevents sleep. It also hides its keep-awake switches, so teachers no longer see a control that they could flip.